**Q: On my Mac, folder permission prompts for Claude Code background sessions used to come back after updates, even though I had already granted access. Did that ever change?**

Claude Code v2.1.295 addressed one cause of it on macOS with the native installer. That release made background sessions that restart together after an update run their host processes from the same `~/.local/share/claude/ClaudeCode.app` folder.

Previously, those processes could run from the binary's own path. macOS can list that path as a separate entry, so the folder-access prompts could return after an update. The prompts exist because the background session host runs as its own process and requests access to protected folders, such as `~/Desktop` or `~/Documents`, separately from your terminal. Background sessions are managed in agent view, a research preview.